When a Salesforce edit fails because the business owner has no right to change that field, the `crm-autopilot` skill in Anthropic's small-business plugin instructs Claude to describe the error as a limit on the owner's access. It should not be presented as the plugin failing. The skill has no way around the user's own permissions: whatever is uneditable for the owner inside Salesforce stays uneditable from the skill. The reason is that writes go through a tool on the Headless 360 connector that runs as the signed-in owner, and that tool is `dispatch`.